**The one-hour wait in a Claude identity provider migration**

Approximately one hour should pass between disabling SCIM pushes (the user-sync events sent by the current identity provider) and the next step of an identity provider migration. Once the wait is over, the administrator opens the "Identity and access" page of every connected organization, found at platform.claude.com/settings/identity for Claude Console and at claude.ai/admin-settings/organization for Claude. On each one, under Global SSO Configuration, the provisioning mode is changed to "Invite only". This step is done only if applicable.